**I scheduled Friday evening, so why does the response show midnight timestamps?**

*My Claude Managed Agents deployment uses `"0 20 * * 5"` in `America/New_York`, and the create response has times ending in `T00:00:00Z`. Did it misread me?*

It parsed correctly. `schedule.upcoming_runs_at` lists the next fire times as UTC timestamps, and on these dates 8 PM Friday in New York is midnight UTC:

```json
"upcoming_runs_at": ["2026-05-09T00:00:00Z", "2026-05-16T00:00:00Z", "2026-05-23T00:00:00Z"]
```

Checking this field after creating a scheduled deployment (beta, `managed-agents-2026-04-01`) is how you confirm that the cron expression and timezone mean what you intended. The list reflects the exact configured schedule, but execution is jittered by up to 15% of the interval between runs, with a 5-second floor and a 9-minute cap.